**Rolling out Claude Desktop to devices that are not ready for Cowork**

A Windows fleet does not have to be fully ready for Cowork, Claude Desktop's agentic workspace, before Claude Desktop for Claude for Government is deployed. Devices that fall short of the Cowork virtualization requirements can still receive the app. Before that happens, a tenant administrator or organization owner goes to Product availability and, for those devices' users (a directory group is one way to target them), sets **Claude Desktop home** to **Chat only**. The setting should be reset after the devices come up to the requirements.